**Total beginner here. Where do I put the text I want to say to Claude when using Anthropic's C# library?**

Wrap the text in a `UserMessageParam`, which represents a message from the user, and put it in the `Messages` list of your request. In the Anthropic SDK for C# (NuGet package `Anthropic`, version 10 or later), the request is a `MessageCreateParams` object:

```csharp
MessageCreateParams parameters = new()
{
    MaxTokens = 1024,
    Messages = [new UserMessageParam("Hello, Claude")],
    Model = Model.ClaudeOpus5_6,
};
```

Replace `"Hello, Claude"` with your own text. `Messages` takes a list, so the square brackets stay even when there is only one message. Send the request to the Claude API with `await client.Messages.Create(parameters)`, where `client` is an `AnthropicClient`.